# Questions and Answers on the Zoom Plugin's Chatbot Guide

**What is the guide, and where does it live?**
"Chatbot Setup - Complete Working Example" belongs to the team-chat skill of the Zoom plugin, a partner-built Claude plugin in the anthropics/knowledge-work-plugins GitHub repository. The plugin helps plan, build and debug Zoom integrations. The guide takes a developer from nothing to an interactive Node.js chatbot, and by its own description the code is complete and production-ready.

**How does the bot present choices?**
`sendMessageWithButtons(toJid, accountId, options)` takes `title`, `message` and `buttons` from its options. It adds a body element of `type: 'actions'` in which every item has `text`, `value` and `style`.

```javascript
await sendMessageWithButtons(toJid, accountId, {
  title: 'Lunch poll',
  message: 'Are you joining?',
  buttons: [{ text: 'Yes', value: 'yes' }]
});
```

**What if a button has no style?**
The helper sets it to `'Default'`, as it would for the button above.

**How are labelled values displayed?**
`sendMessageWithFields` places the title in `head` and sends a `type: 'fields'` element whose items pair a `key` with a `value`.

```javascript
await sendMessageWithFields(toJid, accountId, {
  title: 'Lunch details',
  fields: [{ key: 'Time', value: 'Noon' }]
});
```

**How can a JID such as `toJid` be checked?**
A JID is an address-style identifier. The `isValidJID` helper accepts only a non-empty string that matches `/^[^@\s]+@[^@\s]+$/`. The value `v1abc123xyz@xmpp.zoom.us` passes, whereas a value containing a space, a second @ sign or no @ sign fails.